Homeowners ask a renovation-planning assistant things like "compare flooring, insulation and window options for my attic." The developer has already allowed the agent to spawn copies of itself and now wonders where to describe how the job should be divided.

The place is the coordinator's `system` prompt. In a Claude Managed Agents (beta) multiagent session with `{"type": "self"}` in the roster, the coordinator decides when to use its delegation tools, and no client orchestration code is involved. The prompt guides that decision. In the Python SDK, passed to `client.beta.agents.create`:

```python
system="You are a research assistant. When a request splits into independent sub-questions, delegate each to a copy of yourself, one self-contained task per copy, then verify and combine their reports. When a request needs dozens of sources read, start a workflow run that reads them in parallel and combines the findings.",
```

The delegation sentence sets a trigger (independent sub-questions), a unit of work (one self-contained task per copy) and the coordinator's closing duty (verify, then combine). The last sentence covers dynamic workflows, which remain enabled in this setup.